**Deploying the Claude Cookbook agent through `wrangler.toml`**

The Claude Cookbook's Python research agent, built on the Claude Agent SDK, listens on port 8000, so a host has to know that port and where the image definition lives. On one provider, the `wrangler.toml` file references `hosting/Dockerfile`, while an exported class declares the port:

```javascript
export class Agent extends Container { defaultPort = 8000 }
```

Keeping saved conversations also requires a mount at `/data`. This configuration is for Cloudflare Containers.